A minimal `cma-values.yaml` for the `cma-sandboxes` Helm chart (Claude Managed Agents, beta) contains three settings, and the install fails without them:

```yaml
platform: eks             # gke, eks, or generic
egress:
  clusterCIDRs:
    - 203.0.113.10/32     # the cluster's Kubernetes API endpoint
  cmaServer:
    public: true
```

`platform` takes `gke`, `eks`, or `generic` for any other cluster. `egress.cmaServer.public` is `true` because the Claude API has a public address. In cases that the chart's install guide describes, `egress.clusterIsPrivate: true` replaces `egress.clusterCIDRs`.